Keep your clients switched off a little longer after the sandboxes come up in a database restore of self-hosted Claude Managed Agents. You need evidence that an agent can execute something on the restored deployment. Without that evidence, the clients remain stopped while you troubleshoot, and with it they can be started again. The evidence comes from a simple test: start a session and ask its agent to run a command.